Pollutant Breakdown is a widget in the Tomorrow.io Weather MCP App, a Claude marketplace plugin that renders interactive weather and air quality visualizations in conversations with Claude. It shows detailed concentrations of six pollutants: PM2.5, PM10, O₃, NO₂, CO and SO₂. The app lists it separately from its Air Quality Index (AQI) widget, which pairs current air quality with weather.